**Two teams here use Microsoft Foundry and disagree about whether Claude Opus 5.6 supports keep-tail compaction. Who's right?**

Possibly both, because the answer depends on hosting. Keep-tail compaction (summarize older turns, resend the recent ones verbatim) is a Messages API beta that requires `compact-2026-09-04`, and Foundry has two model lists for it.

Microsoft Foundry (hosted on Anthropic) shares a 17-model list with Claude Models on Google Cloud (Google managed). It contains Claude Opus 5.6 and everything else on the Claude API's list except Claude Mythos Preview.

Microsoft Foundry (hosted on Azure) lists seven models: Claude Opus 5.5, Opus 5, Opus 4.8, Sonnet 5.6, Sonnet 5.5, Sonnet 5 and Haiku 5.5. Opus 5.6 is absent there, so have each team check which hosting it uses.